Having just installed a legal plugin for AI questions, a counsel at a software company wonders how it could know that her company both builds AI products and uses tools bought from others, or which uses the company refuses outright.

In Anthropic's `ai-governance-legal` plugin, from the claude-for-legal repository, the first run is an interview:

```
/ai-governance-legal:cold-start-interview
```

The plugin asks whether the user is an AI builder, a deployer or both, which regulations actually apply, what the use case red lines are, and what a good impact assessment looks like for this team. It then reads the seed documents, the team's own existing papers, to learn the team's real positions and house style. The result is the practice profile that the plugin is built around.